**Q: Why didn't Attention just ship good transcripts and leave it there? What did they need from a model?**

Stewart White, VP of Growth at Attention, said the company realized early on that transcription alone was not enough. In his words, "Sales teams did not need more text; they needed action." Attention's platform, which uses Claude as its reasoning engine, was therefore built to do the administrative work of sales, such as updating a CRM.

That goal came with a scale requirement. A context window is the amount of material a model can take in at once, and White said in Anthropic's case study on Attention: "We needed a model with a massive context window that didn't degrade in performance as data volume increased."